`design-critique`, `design-system-management` and `ux-writing` are three of the six skills in Anthropic's Design plugin (`anthropics/knowledge-work-plugins`). Skills are domain knowledge that Claude uses automatically when relevant. `design-critique` evaluates designs for usability, visual hierarchy, consistency and adherence to design principles. `design-system-management` manages design tokens, component libraries and pattern documentation. `ux-writing` produces microcopy that is clear, concise, consistent and brand-aligned.